Creating an incident on a Checkly status page is the job named by the tool `create-status-page-incident`. Existing incidents have two matching tools, `list-status-page-incidents` and `get-status-page-incident`, and the status pages have `list-status-pages` and `get-status-page`. An agent gets these five status page and incident tools from the "Checkly" plugin in the Claude marketplace, which is Checkly's official MCP (Model Context Protocol) server, Checkly MCP.